A proposal to the Model Context Protocol (MCP) can wait for sponsorship for 180 days. If no sponsor has appeared by then, the pull request is closed, though the Core Maintainers have not declined the idea. Finding a sponsor and reopening the PR brings the Specification Enhancement Proposal (SEP) back with the status `draft`. The Core Maintainers mark this closed but revivable state as `dormant`, which is a separate status from `rejected`.